# Migrating a slow custom tool to async results

This guide covers a Python application on the Claude Messages API whose custom tool `build_report` should acknowledge a call at once and deliver its output later. The request needs a model that supports async tools and the wait tool in `tools`.

**Step 1: mark the first result as running.** A common first attempt returns the text "Report started" with no `status`. The API treats a result without `status` as final, whatever its text says. The call was therefore never async, and the follow-up fails with ``unexpected `tool_use_id` found in `tool_result` blocks`` and has to be dropped. Open the call with `status: "running"` to allow further results.

**Step 2: map your job states.** Only `"running"`, `"completed"` and `"failed"` are valid. Passing through `"queued"` returns `Input should be 'running', 'completed' or 'failed'`.

**Step 3: retire `is_error`.** A block with both `status` and `is_error`, even `is_error: false`, returns `` `status` and `is_error` cannot be sent together ``. If an SDK helper fills in `is_error`, stop using it here and construct the block directly:

```python
STATUS = {"queued": "running", "working": "running",
          "done": "completed", "crashed": "failed"}

def report_result(tool_use_id, job_state, message):
    return {
        "type": "tool_result",
        "tool_use_id": tool_use_id,
        "status": STATUS[job_state],
        "content": [{"type": "text", "text": message}],
    }
```

**Step 4: leave some tools alone.** A tool that can return `tool_reference` blocks should keep a single final result, sent after it finishes and containing only those blocks. That avoids `cannot be mixed with other content`. Putting mixed content in a running or late result triggers a different error, ``a `tool_result` that holds a `tool_reference` block``, because such a call accepts one result only.